**Q: Does the Elastic plugin's ES|QL skill account for my cluster version, and does it run the queries too?**

Yes to both. The `elasticsearch-esql` skill in the Elastic plugin for Claude writes and runs queries in ES|QL, which stands for Elasticsearch Query Language. Its work has three parts. It discovers the schema of the data. It chooses commands that the cluster's version supports, which is how the version enters into the query it writes. It also executes the queries, and it does that through the `elastic` CLI. The skill therefore covers both the writing of an ES|QL query and the running of it.